Text that vanished as a Claude Code session moved to the background was not delivered to Claude if you had just taken it back from the queue at that instant. Had you retrieved it slightly earlier, while `←` was still waiting to background the session, it would have remained in the input box and the move would have been cancelled. Recovery is possible: open the session again, make sure the prompt is empty and nothing is queued, and press `Up`. This works because every taken-back message is stored separately in command history.